# Shift handoff: what remains after the new CA key is stored

**System:** Claude Enterprise MCP tunnel, installed with Helm in two clusters under the name `mcp-tunnel`. The team supplied its own certificate authority (CA) and key, through the Secret that the value `certificates.caSecret` names.

**Done so far:** The old CA's fingerprint and the old Secret's name are in the change record. An Owner added the new CA to the tunnel. Setup issued a server certificate from it in both clusters, the rollouts finished with no old pod left, and the new `ca.key` moved to the secrets manager. The first attempt in the second cluster was repeated, which left an unused new Secret behind.

**Remaining work, in order:**

1. Test the tunnel with a tool call.
2. If the call works, ask an Owner (Owner or Primary Owner role in claude.ai) to go to **Certificates** on the tunnel's page and revoke the CA with the old fingerprint. If it fails, leave both CAs in place.
3. Clean up Secrets in each cluster. This is the last step of the procedure.

| Secret | Action |
| --- | --- |
| The old CA's Secret, by its recorded name | Delete |
| The unused new Secret from the repeated step | Delete |
| `mcp-tunnel` | Keep |
| The Secret that `certificates.caSecret` names | Keep |

**Risk to keep in mind:** Revoking a CA takes effect immediately. An install that still uses it fails its requests from that moment until an Owner adds the CA back or someone replaces it. Going back to the old CA is possible only while it is active and has more than 90 days left, and that path uses the old Secret, so neither the revocation nor the deletion should happen ahead of a passing test.